A developer who wants CRM communication workflows built on Zoom Phone can combine three things: Zoom Phone Smart Embed, OAuth-authenticated Phone APIs, and the ingestion of webhooks and events. That combination is the subject of a guide shipped with the partner-built Zoom plugin for Claude, found in the anthropics/knowledge-work-plugins repository on GitHub. The guide sits among the plugin's general use cases and carries the title "Zoom Phone Smart Embed CRM Integration".